**Routing `bridge.claudeusercontent.com` under IP allowlisting**

`bridge.claudeusercontent.com` needs specific routing when an organization using Claude Desktop has IP allowlisting enabled for Claude. The host should go through the same proxy egress as `claude.ai` and `api.anthropic.com`. Where that routing isn't possible, the fallback is to add the egress address that the proxy uses for this host to the organization's IP allowlist. That fallback is appropriate only when the address is dedicated to the organization, since a shared proxy egress range also admits the proxy vendor's other customers.